An esports site lets fans watch a match recap being written. Fans already on the page see words flowing, but anyone who joins mid-paragraph sees nothing until the finished paragraph lands. Each browser tab gets a stream connection of its own.

Event deltas, the live text previews of Claude Managed Agents (beta), work this way by design. A connection receives deltas only if it opted in with the `event_deltas[]` query parameter, and only while it stays open. If it was established after a model request began, it gets no deltas for that in-flight event. The opted-in, open-connection rule covers `GET /v1/sessions/{session_id}/events/stream` and every `GET /v1/sessions/{session_id}/threads/{thread_id}/stream` alike, so moving to a thread stream is no workaround.

Late arrivals still get the complete buffered `agent.message`. To show a preview, open the stream first and send the `user.message` afterward.